A market-intelligence product compiles research briefs with Claude. Its developer read that dialing down the model's work barely hurts research quality, and plans to apply the lowest setting to whichever model ships.

The setting is `effort`, which governs thinking, tool calling, and self-verification, and its effect on research tasks varies. On DeepResearch Bench II, Claude Fable 5.2 scored 3.3 points higher at `high` than at `low`, for 3.2 times the cost ($4.82 USD against $1.49 USD per task). It did not score measurably higher at `medium` than at `low`. On DRACO, Claude Opus 5.5 scored 13.3 points lower at `low` than at `medium`.

These results come from different models on different benchmarks. They show that the answer varies without explaining why. The developer should measure the model that will ship, grading sample briefs at two or three effort levels, each in a separate session.